Reaching a local database, a cloud API and an internal service from one Claude Code plugin takes a single Model Context Protocol (MCP) configuration, because server types can be mixed. In plugin-dev's multiple servers example, `internal-service` uses `"type": "http"` with `"Authorization": "Bearer ${API_TOKEN}"`, and `cloud-api` uses `"type": "sse"`. The stdio entry runs its script from `${CLAUDE_PLUGIN_ROOT}` and keeps its database under `${CLAUDE_PLUGIN_DATA}`:

```json
{
  "local-db": {
    "command": "node",
    "args": ["${CLAUDE_PLUGIN_ROOT}/servers/local-db.js", "--db-path", "${CLAUDE_PLUGIN_DATA}/data.db"]
  }
}
```